Marisa runs a small landscape design firm and has her client meetings captured through the week. By Friday she wants to work with those records inside Claude, without opening each one separately and copying text across. The tool that fits her case is Vibe AI, a plugin listed in the Claude marketplace, where a plugin is an add-on that connects Claude to another service. Its listing describes it as "Transcripts, summaries, action items, and memos from your Vibe Bot and Vibe Dot meetings". So if Marisa's meetings are captured with Vibe Bot or Vibe Dot, the plugin brings those four kinds of content into Claude. To set it up, she opens the listing at claude.com/marketplace/plugins/vibe-ai and uses its "Add to Claude" button, which opens in a new tab.